**List RBAC Roles (Claude API)**

List RBAC Roles is a Claude API endpoint reached with `GET /v1/organizations/rbac_roles`. It returns the RBAC (role-based access control) Roles that exist in the organization. The endpoint belongs to the RBAC Roles API, which is available to Claude Enterprise organizations only, so an organization of another type cannot use it to list roles.

```bash
curl https://api.anthropic.com/v1/organizations/rbac_roles \
    -H 'anthropic-version: 2026-10-21' \
    -H "Authorization: Bearer $ANTHROPIC_API_KEY"
```